**Do I put the JWT itself into `ANTHROPIC_IDENTITY_TOKEN_FILE`? I was going to have my entrypoint script `cat` the token into that variable.**

Skip the script, because the variable takes a path. In a Kubernetes pod that uses Workload Identity Federation (WIF) for the Claude API, it names the place where the projected service account token is mounted. With a volume mounted at `/var/run/secrets/anthropic.com` and a projection whose `path` is `token`, the setting is:

```yaml
env:
  - name: ANTHROPIC_IDENTITY_TOKEN_FILE
    value: /var/run/secrets/anthropic.com/token
```

Each time the Anthropic SDK exchanges the Kubernetes token for an Anthropic access token, it reads that file from disk. The `serviceAccountToken` projection writes a fresh JWT there before `expirationSeconds` runs out, so the SDK picks up whatever the file holds at that exchange.